`input_tokens`, reported under `usage` in Claude Messages API responses, grows across a tool loop. The second request is billed for the tool definition, the question, the tool call and the tool result. In one `get_weather` exchange on `claude-opus-5-6`, the count went from 610 in the first response to 720 in the second.

```json
"usage": { "input_tokens": 610, "output_tokens": 74 }
```

```json
"usage": { "input_tokens": 720, "output_tokens": 41 }
```